**Where finished and unfinished output go at a token limit or timeout**

Consider a Claude API response that finishes one block, begins a second, and then reaches `max_tokens` or the server timeout. With the Resumable Messages beta enabled, the two blocks are returned in separate places. The finished one is listed with the complete blocks, a list that stays empty if nothing finished. The unfinished one is shown from its beginning in a second list, which has no items when the stop lands between blocks or within `redacted_thinking`. The first list is `content`, and the second is `incomplete_content`.